Ten days into onboarding, a shipping broker still shows nothing in the status column of a customs-paperwork app. The broker filed its application with Anthropic itself, and the app's developer considers flagging the account to hurry things along.

That step doesn't apply here. A customer who applies to Anthropic directly for Enterprise Frontier Safeguards (EFS) has no eligibility mark. Until Anthropic approves them, `programs.efs`, the EFS status on their Claude Platform user profile, can be empty.

The developer has one check to make: retrieve the individual user profile again without any beta whose name starts with `user-profiles-`, because some of those betas leave out `programs`. Looking for a mark in `policy_attestations` or adding one isn't part of the process for this customer. If the status is still empty after the re-read, the developer asks the broker where its application stands.